**Q: Custom connector setup, Pro plan. The sign-in method was already filled in. Can I just leave it?**

Check it before you move on. When you add a custom connector (a link from Claude to a remote MCP server) on a Pro or Max plan, Claude detects an option under Sign-in method after you enter the server URL and click "Continue." The detected option is a starting point, and you should change it if your server needs something different. There are three choices: "OAuth," "API key," and "No sign-in." If the selected one matches what your server needs, keep it. If, say, the server expects an API key and "OAuth" is selected, switch to "API key" before you click "Add."